# Mistakes to Avoid When Reading Schwab Data

The Schwab read rules in Anthropic's Claude for Financial Advisors plugin correct several assumptions that would produce a wrong field or a refused call.

1. **Assuming everyone named on an account owns it.** A person may only have authority over the account. `schwab-as-list-account-owners`, searched by each household member's name, returns a `role` that shows the difference, and each holder is reported with that role. A name search in `schwab-as-list-accounts` returns no role.

2. **Taking a payee for a beneficiary.** The name on a money-movement instruction is its payee and never an account's beneficiary. The rules say Schwab reports no beneficiaries, so each beneficiary field reads "— not available (Schwab doesn't report account beneficiaries)". For a money-movement counterparty, Claude returns the name and masks any bank account number it includes.

3. **Reading "percent of account" as a share of total value.** The base is the account's long securities market value, and the figure is a fraction between 0 and 1. A value of `0.2479` stands for 24.79% of the securities held long. It is never converted, and it is shown next to the position's market value and the long securities market value.

4. **Counting only New alerts as open.** An alert whose reply type asks for action is open too. `schwab-as-list-alerts` supplies subject, type, priority, status, reply type and date, which is enough for a read. The service-request status feed only reads and may also be used.

5. **Sending one transaction date.** `schwab-as-list-transactions` refuses `filterStartDate` alone and `filterEndDate` alone. Pass both, or omit both for the default window.